An intern at a real estate firm is adding an exit button to the page where agents hold virtual open houses. She is unsure whether clicking it should take the visitor out or shut the session down.

The Zoom Meeting SDK Web Component View, which embeds a Zoom meeting inside a web page, treats these as two separate methods. The Component View skill of the partner-built Zoom plugin in anthropics/knowledge-work-plugins shows `client.leaveMeeting()` for leaving the meeting and `client.endMeeting()` for ending it. Ending is marked host only, and leaving carries no such restriction.

```javascript
// Leave meeting
client.leaveMeeting();

// End meeting (host only)
client.endMeeting();
```

For visitors, the intern's button should call `leaveMeeting()`. A second button calling `endMeeting()` makes sense for the agent who hosts, and `client.isHost()` tells her code whether the current user is the host.